**Our Owner has the Certificates list open and wants to know which tunnel CA to revoke, and when. What do I tell her?**

Tell her to wait until a tool call through the Claude Enterprise MCP tunnel has passed its test on the new certificate. That timing is the same whether the setup component created the old certificate authority (CA) or you supplied it. Once the test passes, give her the old CA's fingerprint, which you recorded at the start of the replacement, and she revokes the entry with that fingerprint under **Certificates** on the tunnel's page in claude.ai.

The order matters because revocation takes effect immediately. Any install still using the revoked CA starts failing requests at once, and it keeps failing until an Owner adds that CA again or you replace it.